**`RequestOptions`, default timeouts and `X-Stainless-Timeout` in the Anthropic TypeScript SDK**

`RequestOptions` is a type that the Anthropic TypeScript SDK (anthropic-sdk-typescript) began exporting in version 0.6.1, released on 2023-08-23. The same release allowed a default timeout to be set for clients. `X-Stainless-Timeout` is a header that the SDK client began sending much later, in version 0.37.0, released on 2025-02-24.